A deploy script for an engineering team's code-review plugin skips its final step whenever the desired build is already live. That shortcut leaves a gap if the script is meant to decide what members get.

In the Claude Enterprise Plugins API, choosing a served version pins an organization-owned plugin to it. A pin last set in claude.ai can let an administrator's later save there become served without anyone choosing it, while a pin last set through the API holds such a save until it is chosen. No field shows where the pin was last set.

The script should therefore call `POST /v1/organizations/plugins/{plugin_id}` with the desired `served_version_id` on every run, even when that version is already served. Each successful request sets the pin through the API again and cancels any wait, meaning a stored version pending its content scan before being served.